**extract_html**

`extract_html` is a Python helper in the Claude Cookbook's frontend aesthetics notebook that pulls the page out of Claude's response. It returns the first fenced code block that its regular expression matches, or `None` when there is none. The helper depends on the system prompt, which requires the HTML to be wrapped in triple backticks with the `html` language identifier. On `None`, the calling function raises a `ValueError` and saves no file.

````python
def extract_html(text):
    pattern = r"```(?:html)?\s*(.*?)\s*```"
    matches = re.findall(pattern, text, re.DOTALL)
    return matches[0] if matches else None
````